The stock-photo vendor behind a greeting-card designer has just put its remote tool server behind OAuth sign-in. The app's developer holds a token and considers running a small proxy whose only job would be to attach it.

No proxy is needed for that. The MCP connector, a beta Messages API feature that connects to remote Model Context Protocol (MCP) servers, supports OAuth Bearer tokens for authenticated servers. The token goes in `authorization_token`, a string field on the server's entry in the `mcp_servers` array:

```json
{
  "type": "url",
  "url": "https://photos.example.com/sse",
  "name": "stock-photos",
  "authorization_token": "YOUR_TOKEN"
}
```

Unlike `type`, `url` and `name`, this field is optional. It is set when the MCP server requires an OAuth authorization token, and an entry for a server without that requirement can leave it out.